A support-tools lead at a bicycle retailer runs an agent on the Claude API platform that keeps notes between conversations. Its answers have shifted, and she wonders whether a note was edited or whether someone only renamed the place where the notes are kept.

The Claude Compliance API activity feed (`GET /v1/compliance/activities`) distinguishes the two. Individual agent memory documents are logged as `platform_memory_created`, `platform_memory_deleted` and `platform_memory_updated`, the last meaning that the document's content or path changed. Agent memory stores have their own types: `platform_memory_store_created`, `platform_memory_store_archived`, `platform_memory_store_deleted` and `platform_memory_store_updated`, which means that the store's name, description or metadata changed.

For edits to documents, she filters with `activity_types[]`:

```http
GET /v1/compliance/activities?activity_types[]=platform_memory_updated
```